**`ANTHROPIC_API_KEY` and `ANTHROPIC_AUTH_TOKEN` with the HIPAA configuration**

`ANTHROPIC_API_KEY` and `ANTHROPIC_AUTH_TOKEN` are examples of credentials that Claude Code uses to reach Anthropic. When a Claude Enterprise organization has the HIPAA configuration applied (unified or earlier), Claude Code removes such credentials from the environment of the shell commands, hooks, and MCP servers that it starts. An MCP server or hook that reads `ANTHROPIC_API_KEY` consequently stops authenticating.